A job board for nurses has a catch-all rule: whenever a returning sign-in looks odd, bounce the browser back to Claude with an error. A reviewer flags the rule, since some of those returns can't be tied to anything the board started.

The board uses sign-up from a connector, part of the signing in with Claude beta. It saves Claude's authorization request under a random value and sends that value as `state` in its own sign-in request to `auth.claude.com`. On the callback, it finds the saved request by `state` and checks the callback's `iss` parameter.

Two results leave Claude out of the redirect. One is a `state` that matches neither a saved Claude request nor a flow that the board's product started. The other is an `iss` that is missing or wrong. Either way, the browser goes to an error page on the board's own site, not to Claude's `redirect_uri`.